**Create RBAC Group with curl**

Create RBAC Group is called with curl by posting JSON to `https://api.anthropic.com/v1/organizations/rbac_groups`. The command below creates an RBAC Group named "Engineering", authenticating with a bearer token read from the `ANTHROPIC_API_KEY` environment variable. This Claude API endpoint is available to Claude Enterprise organizations only.

```bash
curl https://api.anthropic.com/v1/organizations/rbac_groups \
    -H 'Content-Type: application/json' \
    -H 'anthropic-version: 2026-10-21' \
    -H "Authorization: Bearer $ANTHROPIC_API_KEY" \
    -d '{
          "name": "Engineering"
        }'
```